The fields that a read of CAIS fills, the status it returns and its way of quoting what CAIS's assistant CAISey does not hold are all decided by that read's own instructions. Three other matters are settled elsewhere in the Claude for Financial Advisors plugin: the wording of each question, the choice of thread, and the handling of answers that only CAISey gives. Those three are the scope of the rules titled "Asking CAISey", kept in `providers/cais/ask-caisey.md`.